To stop Claude Code from showing cost warning messages, assign the value `1` to the environment variable `DISABLE_COST_WARNINGS`. For a change that persists across launches, add it under the `env` key in `~/.claude/settings.json`, creating the file if it doesn't exist. Claude Code reads the value directly from that file:

```json
{
  "env": {
    "DISABLE_COST_WARNINGS": "1"
  }
}
```